To find out what a Claude Managed Agents agent did during a session and how much it used, a developer can turn to the Claude Console, which has a view for inspecting sessions. Per-session usage totals cover the consumption side of the question. Managed Agents offers the Console view and those totals under the name session viewer.